**Per-agent reasoning effort and permissions in the Claude Agent SDK**

Each subagent can have its own reasoning level, given as a number or as one of five names: `'low'`, `'medium'`, `'high'`, `'xhigh'` and `'max'`. That value goes in the `effort` field of its `AgentDefinition`. How tool execution is permitted within the agent is configured through a different field, `permissionMode`, and whether that mode is in force depends on the subagent inheritance rules. You may omit either field.

```python
from claude_agent_sdk import AgentDefinition

agent = AgentDefinition(
    description="Checks code style.",
    prompt="You check code against style rules.",
    effort="low",
)
```